A team filling a sprint needs to see whether it has taken on too much. Canopy, a JIRA-like project management app specified for a coding agent to build, compares committed story points against available capacity and shows a warning when the sprint exceeds it. Users filter the backlog, drag issues across or bulk-add a selection, and can auto-assign by component ownership; pressing "Start Sprint" makes the sprint active. These features belong to the sprint planning view in `prompts/canopy/BUILD_PLAN.md`, part of Anthropic's archived GitHub repository anthropics/riv2025-long-horizon-coding-agent-demo.